Elena wrote a script that reads saved Claude Code conversation text and tries to pull out answers with regular expressions. It keeps tripping over the formatting.

Her input comes from `/export`, whose rendered transcript is meant for human readers. Claude Code offers other interfaces that give scripts structured data, and the right one depends on what triggers the script:

* For a single run whose result is captured, `claude -p` with `--output-format json` or `stream-json`.
* For a question to an existing session, `claude -p --resume` with the session ID.
* For reacting to session events, the `transcript_path` field that hooks and status line commands receive as input.
* For Claude embedded in a TypeScript or Python app, the Agent SDK.

Elena's script runs nightly and asks one fresh question, so the first fits:

```bash
claude -p --output-format json "summarize open TODOs"
```